Model Context Protocol (MCP) is often mistaken for tool use, but the two are different concepts that complement each other. MCP servers provide tool schemas and functions that are already defined. Tool use refers to how Claude actually calls those tools. A `get_repos` tool supplied by a GitHub MCP server comes from MCP, while Claude's act of calling it is tool use.